"Custom PR Review Checklist" is a workflow in the Claude Code Action solutions guide (`docs/solutions.md` in anthropics/claude-code-action) that enforces a team's specific review criteria. It triggers on `pull_request` types `opened` and `synchronize` and places a structured Markdown checklist in the action's `prompt` input. After the checklist, the example prompt closes with instructions for handling the items.

```yaml
name: PR Review Checklist
on:
  pull_request:
    types: [opened, synchronize]
```

```
For each item, check if it's satisfied and comment on any that need attention.
Post a summary comment with checklist results.
```